An administrator for an engineering consultancy wants staff to bring presentations over from old laptops but not visual mockups. He never configured a key for mockups and figures that they're blocked. In Claude Desktop on third-party (3P), an unset key blocks nothing here.

When a user imports a confirmed export file from another device, designs and slide decks come in only if `artifactsEnabled` is `true`, and users find them under **Artifacts**. To keep designs out, he must set `artifactsDesignEnabled` to `false`. Setting `artifactsSlidesEnabled` to `false` does the same for decks. Leaving out either key doesn't keep designs or decks out.

One more condition applies: while tasks are turned off, designs and decks are imported only if Chat is on or users can run Code sessions on the device. For his goal, he sets `artifactsEnabled` to `true` and `artifactsDesignEnabled` to `false`.